**Q: Anthropic's three agent workflow patterns: I have to pick one and stick with it, correct?**

No. Anthropic's March 5, 2026 article on workflow patterns for AI agents describes the three as building blocks rather than rigid templates, and says teams will often combine or nest them as requirements evolve. Each does a different job:

1. Sequential workflows execute tasks in a fixed order.
2. Parallel workflows run independent tasks across agents simultaneously.
3. Evaluator-optimizer workflows handle outputs that need iterative refinement.

According to Anthropic, every type solves specific problems and carries clear tradeoffs around complexity, cost, and performance.